**Powered by Claude (partner directory)**

Powered by Claude is a page on claude.com, at claude.com/partners/powered-by-claude. It describes itself as "A curated list of businesses that use Claude to build better, faster, and safer." Each entry gives a short description of a company or product and carries one or more category tags. The tags include Coding tools, Creative content, Cybersecurity, Business intelligence, Data and analytics, and Communications. Cursor, for example, is tagged Coding tools, while Elastic carries both Cybersecurity and Data and analytics.